The Riverside connector for Claude, listed in the Claude marketplace, includes a group of tools for creating and managing edits of videos and podcasts made on the Riverside platform. Among the tool names on its listing are these:

```
editing_create_edit_from_recording
editing_clone_edit
editing_cut_time_ranges
editing_apply_verified_edit_plan
editing_batch
editing_get_revision
editing_compare_revisions
```

Each of these names carries the `editing_` prefix.